**A reminder that doesn't name the branch**

Noor notices that the end-of-turn message to Claude reads "on the branch checked out in the project directory" and considers editing it to print the actual branch name.

The wording is deliberate. The reference Stop hook for Claude Code self-hosted runners (self-hosted environments are in public beta on Team and Enterprise plans) runs when Claude finishes responding, and it leaves the branch name out because that name is not trusted text. It inserts only `$unpushed`, a commit count from `git rev-list`. Here `$d` holds `$CLAUDE_PROJECT_DIR`:

```sh
git -C "$d" symbolic-ref -q HEAD >/dev/null 2>&1
if [ $? -eq 1 ]; then
  printf '{"decision":"block","reason":"There are %s unpushed commit(s) on a detached HEAD. Please create a branch and push it to the remote repository."}' "$unpushed"
else
  printf '{"decision":"block","reason":"There are %s unpushed commit(s) on the branch checked out in the project directory. Please push these changes to the remote repository."}' "$unpushed"
fi
```

With `-q`, `symbolic-ref` exits 1 on a detached HEAD. In that case Claude is asked to create a branch and push it. Otherwise Claude is asked to push the checked-out branch.